The edit was saved and reviewed, and a developer at a laundry-pickup service marked the ticket done. She had corrected `mail.port` from `465` to `587` on the team's self-hosted Claude Managed Agents server after the log flagged it. One step remained.

Every settings error on a self-hosted Managed Agents server ends with the same action: restart the server after the fix. That holds for mail errors, for `console.url` errors such as a non-`https` address or a path, and for a settings file with two sections of the same name.

Some cautions apply. Search the server log before restarting. On Docker Compose, run `docker compose up` only in a terminal with no `ANTHROPIC_`, `CMA_`, `SSL_CERT_`, or proxy variables set, using the `COMPOSE_FILE` value or `-f` options that started the stack. A risk detection check fails if the server shuts down while it runs.